# The diligence-issue-extraction skill in Anthropic's corporate-legal plugin

Anthropic's claude-for-legal repository on GitHub includes a corporate-legal plugin, and one of its skills is diligence-issue-extraction. It works on a virtual data room (VDR), the document collection reviewed in deal diligence. The skill frames its purpose with an illustration: a data room holds 2,000 documents, and somewhere among them are the 30 that matter for the deal. To find them, it reads documents against the house diligence categories and materiality thresholds, extracts issues, and writes findings in the house memo format.

A user invokes it as `/diligence-issue-extraction`, with a VDR folder path or a category name as the argument. Its description also lists the requests it is meant for: "review the data room", "extract issues from [folder]", "diligence review", "what's in the VDR", or simply pointing at VDR documents.

Two files supply the context. The practice-level file, `~/.claude/plugins/config/claude-for-legal/corporate-legal/CLAUDE.md`, holds the categories, the materiality thresholds and the issues memo format. A deal-level file in the same directory, `deals/[code]/deal-context.md`, holds deal-specific thresholds and the location of the VDR. When the deal file does not exist, the skill instructs Claude to ask which deal the work is for.

Handoffs sit at both ends of the reading. Before any documents are read, Claude is told to check `ai-tool-handoff`, and if the category is bulk and a tool is configured, to hand off first. Once findings are written in the house format, consents are passed to the closing checklist.